**Conversation counts versus session counts in Get Connector Usage**

*My code reads `distinct_session_connector_used_count` from every metrics object, and it finds nothing under `chat_metrics`. Aren't they all the same shape?*

They use two different field names. In the response of the beta endpoint `GET /v1/organizations/analytics/connectors`:

- `chat_metrics` and `chat_cowork_unified_metrics.chat` report `distinct_conversation_connector_used_count`.
- `claude_code_metrics`, `cowork_metrics`, `chat_cowork_unified_metrics.sessions`, and each Office product in `office_metrics` (`excel`, `outlook`, `powerpoint`, `word`) report `distinct_session_connector_used_count`.

Guard your reads of `chat_cowork_unified_metrics` too. It is omitted where Chat and Cowork unified (Cowork's features inside claude.ai chat) is not available, and its counts are null in date-range mode where they cannot be computed. The endpoint requires Claude Enterprise and the `read:analytics` scope.